A hematology researcher measured both RNA and proteins in the same cells and now has two matrices, with no idea where the second one belongs. For this kind of data, CITE-seq, the data preparation reference in the scvi-tools skill of Anthropic's Bio-Research plugin sets up the totalVI model. The RNA stays in `adata.X`, and the protein counts are kept as a separate matrix: a numpy array stored in `adata.obsm["protein_expression"]` on the same AnnData object. Registration goes through the `TOTALVI` class, where `protein_expression_obsm_key` gives the key under which the protein array was stored, `layer` names the raw counts layer and `batch_key` names the batch column.

```python
adata.obsm["protein_expression"] = protein_counts  # numpy array

scvi.model.TOTALVI.setup_anndata(
    adata,
    layer="counts",
    batch_key="batch",
    protein_expression_obsm_key="protein_expression"
)
```